"Will we have to copy everything somewhere else first?" asks Hana, a data engineer at a wind energy company. Her team stores years of turbine readings in its lakehouse, and she does not want to maintain a second copy just so an AI agent can query them.

According to the Dremio Cloud listing in the Claude marketplace, no copy is needed. Dremio provides a Model Context Protocol (MCP) server through which AI agents access and query lakehouse data, and the listing states that queries are executed directly on the data in the lakehouse, "with no data duplication or movement." It names three formats: Iceberg, Parquet and Delta. Hana's readings are in Iceberg tables, so by Dremio's description they stay where they are while the agent's queries run against them.